**Showing a user's video: deprecated and non-deprecated calls**

Rendering video onto a canvas with `renderVideo(canvas, userId, ...)` and ending it with `stopRenderVideo(canvas, userId)` carries a deprecation mark in the Zoom Video SDK for Web, as recorded in the navigation guide of the Zoom plugin for Claude. The same `Stream` object offers a pair without that mark. A user ID and a quality passed to `attachVideo` yield a `VideoPlayer`, and `detachVideo`, whose `element` argument is optional, gives back a single `VideoPlayer` or an array.

```js
const stream = client.getMediaStream(); // client is the VideoClient singleton
stream.attachVideo(userId, quality);
stream.detachVideo(userId);
```